**Does Claude Opus 5.6 need a preamble on system messages after tool results?**

*Seems like wasted tokens. System role is system role, so surely bare text like "Approved: use plan B" gets picked up?*

It may not be. On Claude Opus 5.6, a Messages API system message sent after tool results should begin with a line that introduces the text. When that line is missing, the model might ignore things like a decision or a handoff note. Choose the opener by where the text originated. Application text starts with "This app received the following while you were working." The end user's own words start with "The user sent the following message while you were working." Your approval would look like this:

```json
{
  "role": "system",
  "content": "This app received the following while you were working. Approved: use plan B."
}
```